A freight-quote service pins its Java dependencies and hasn't updated the Claude Java SDK in a long while. A new `Quote` class gets refused on the developer's laptop before anything is sent, although a colleague on a newer SDK release uses the same class without trouble.

Structured outputs have Claude return JSON that follows a schema, and in Java that schema is validated twice: locally by `outputConfig`, and remotely by the API when it receives the request. An outdated SDK version's local validation might reject a schema that remote validation accepts. For compatibility issues like this, disable the local check by passing `JsonSchemaLocalValidation.NO`:

```java
import com.anthropic.core.JsonSchemaLocalValidation;
// ...
.outputConfig(Quote.class, JsonSchemaLocalValidation.NO)
```

Only the SDK's own check is switched off. The API still validates the schema on arrival.